"Suspect the instrument before the system" is a rule in the deploy-rollout triage reference of Anthropic's On-Call Kit, and it applies when evidence says something impossible. The fictional illustration involves a code search reporting that the webhook-send call "wasn't in the file" on the deployed revision. The search tool had silently skipped the file after mis-detecting it as binary. A read pinned to a commit SHA showed the call had been present all along, and the detour cost an hour.